To keep a rewrite, a hook must hand back output in the same shape the tool itself produces. Since Claude Code 2.1.334, a rewrite that the tool cannot use leads to an error sent to Claude, and the error states that the tool can't use it. Hook authors meet this rule in managed `PostToolUse` hooks, which that release changed.